Some developers would rather not choose by hand which content block to mark for prompt caching in a Claude Messages API request. The API can make the placement itself, and the position it uses is the last cacheable block. To get this behavior, the marker moves out of the individual block and onto the request body:

```json
{
  "model": "claude-opus-5-6",
  "max_tokens": 16000,
  "messages": [{"role": "user", "content": "<long document...>"}],
  "cache_control": {"type": "ephemeral"}
}
```

The option shown is the top-level `"cache_control"` field.